**Website embed and mobile wrapper compared: two ways to deliver a Zoom Virtual Agent campaign**

A Zoom Virtual Agent campaign can reach customers on a website or inside a native app. The Zoom plugin for Claude, a partner-built plugin kept in the anthropics/knowledge-work-plugins repository, treats these as separate scenarios in its virtual-agent skill and gives different advice for each.

| | Website campaign entry | Native mobile wrapper (Android/iOS) |
|---|---|---|
| How the campaign is loaded | Campaign embed snippet | Campaign URL hosted in a WebView or WKWebView |
| How it is tailored | `show()`, `hide()`, `open()` and `close()` for page-specific behavior | Injected customer context: `language`, name, profile fields |
| Routing advice | The snippet controls initial bot routing without code redeploys | Exit and handoff messages are routed into native app state |

On the web, the skill's advice centers on the entry point. The embed snippet decides how the bot is first routed, and the four methods let each page behave in its own way. In a mobile app, the advice centers on traffic across the boundary between web content and native code: customer context goes in, and exit and handoff messages come out into the app's state.

A third scenario in the same skill, URL navigation governance, speaks in terms of an app and a system browser. It recommends opening trusted links inside the app and, when policy requires, passing external links to the system browser. It also names two link mechanisms that should be handled explicitly: links marked `target="_blank"` and calls to `window.open`.